**What does `defer_loading` do to a tool? I thought anything in `tools[]` is visible to Claude.**

Under the Claude API's mid-conversation tool changes beta, on supported models such as Claude Fable 5.2, a deferred tool is known to the request but stays out of the model's context until a `tool_addition` block surfaces it. The flag sits beside `name`, `description` and `input_schema`, as in this Python list:

```python
tools = [
    {"name": "get_weather", "description": "Get weather",
     "input_schema": {"type": "object", "properties": {"city": {"type": "string"}}}},
    {"name": "get_forecast", "description": "Get 5-day forecast",
     "input_schema": {"type": "object", "properties": {"city": {"type": "string"}}},
     "defer_loading": True},
]
```

Here `get_forecast` begins hidden. It loads once you append a system message to `messages[]` with a `tool_addition` block naming it. The beta header is `inline-tools-2026-09-15` or `mid-conversation-tool-changes-2026-07-01`.